A brand protection manager at a footwear company needs to note which product categories each mark covers, whether the mark is still being sold under, and which ones a firm abroad looks after. The register of the `/ip-legal:portfolio` skill, in the IP Counsel plugin of Anthropic's claude-for-legal repository, has a field for each point:

```yaml
classes: ["9", "42"]
use_in_commerce: true
agent_managed: false
```

The `classes` field holds Nice classes for trademarks and CPC/IPC classes for patents, and it is null for other asset types. The `use_in_commerce` field applies to trademarks only. It drives the analysis for the §8 Declaration of Use, the US filing due between the 5th and 6th anniversary of registration. She sets `agent_managed` to true for any asset managed by a foreign associate or by outside counsel.